Finance at a travel-itinerary app asks for a weekly chart of Claude consumption and spend. The developer's current job calls `GET /v1/organizations/usage_report/messages` and `GET /v1/organizations/cost_report` with hand-written HTTP, because those legacy, still-supported reports are not in the SDKs.

The Usage and Cost Analytics API, which is in beta, has SDK and CLI support on Claude Platform and serves Console and Claude Enterprise organizations alike. It lives at `/v1/organizations/analytics/usage` and `/v1/organizations/analytics/cost`. In the Python SDK, the calls are `client.beta.organization.analytics.usage.list` and `client.beta.organization.analytics.cost.list`. The CLI has one command for each:

```bash
ant beta:organization:analytics:usage list
ant beta:organization:analytics:cost list
```

Although it shares the `.analytics` accessor, this API is separate from the Claude Enterprise Analytics API.